**The short login URL from Claude Code opens an error page. How do I get the long one?**

Set the environment variable `CLAUDE_CODE_FULL_SIGN_IN_LINK=1`, which makes Claude Code print the full sign-in link:

```
CLAUDE_CODE_FULL_SIGN_IN_LINK=1 claude auth login
```

The variable was added in Claude Code 2.1.330 (November 20, 2026), the same release that made the claude.ai sign-in link shown by `/login`, `claude auth login` and `claude setup-token` much shorter. It is meant for two cases. One is yours, where the short link shows an error. The other is a script that reads values from the link.